**Q: Our rollout is stuck between canary and full, but no metric is red. One of them just stopped reporting. What's going on, according to the On-Call Kit?**

The kit's deploy-rollout triage reference, a fictional worked example in anthropics/oncall-kit, has a row for this, which it marks as seen once and unverified. It applies when the ramp gate, the check that lets a rollout advance, reads a metric that stopped emitting, as opposed to one that went red. The usual meaning is that the gate fails closed on missing data, so the ramp is waiting on a signal that will never arrive. Either fix the signal or have a human explicitly decide the step. The reference warns never to treat "no data" as "healthy".